Proactive replies in Claude Tag (the Respond automatically setting) make Claude look at every new post in the channel. That suits a channel where each new message is an alert someone would investigate anyway. The setting still works in noisier places, such as a busy feed of warnings or deploy notices. There, tell Claude in a message which types of posts it should look into and which it should ignore.